When Claude Fable 5.2 declines a request and the application wants another model to try it, there are two routes. Writing custom retry logic is one. The second lets the platform do the re-run and is offered in beta on the Claude API and on Claude Models on Google Cloud (Anthropic managed). To take that route, send the beta header `server-side-fallback-2026-07-01` and set the `fallbacks` parameter to `"default"` in the request.